**Pointing a colleague at a failed deploy on a build server**

A deploy has failed, and you want a colleague to start a Claude Code session over SSH on `build.example.com`, port 2222, in the folder `/srv/payments`, with the request already typed. One Claude Desktop link can carry all four pieces, with spaces in the prompt encoded as `%20`:

```text
claude://code/new?ssh_host=build.example.com&ssh_port=2222&ssh_folder=/srv/payments&q=Investigate%20the%20failed%20deploy
```

This is an SSH link, supported from Claude Desktop v2.110.0. Your colleague confirms the connection and decides whether to send the prompt.